The Flexpa connector for Claude covers a user's results and documents, among other topics. Results means lab panels and individual observations, provided with reference ranges and abnormal flags. Documents means clinical notes and other documents. Flexpa's Claude marketplace listing also states that full text search is available across the user's whole record.